A paralegal uses AI for several routine jobs and suspects she has blind spots about where it could let her down. She isn't sure how to surface them.

One step of "Mapping Your Current AI Use", the opening exercise in Claude Academy's AI Capabilities and Limitations course, does this. She shares her list of 4–6 recent AI tasks with Claude, or any AI assistant, and asks:

"For each of these tasks, what's one way this could go wrong if I'm not paying attention?"

Next she checks whether the failure modes it names, the ways each task might go wrong, feel relatable. When they don't, the course tells her to push back, continuing with her own account:

"That doesn't match my experience. Here's what actually went wrong..."